Claude Code, opened in a session inside a project's repository, is the no-setup route to Claude Design prototypes that match a product. The user asks for the design from that session, and Claude reads the code and picks up the colors, type and spacing that the product already uses. It is the alternative to setting up a design system in Claude, which remains the recommended approach.